Sonnet 5.6 is the default small/fast model for Claude Code on the Amazon Bedrock Invoke API. The small/fast model is the one used for background tasks such as generating session titles. This default holds when no pinning variables are set, and in a `us-*` region it appears as, for example, `us.anthropic.claude-sonnet-5-6`. Your region can keep you on an older model version, so Sonnet 5.6 is not guaranteed everywhere.